**Distributing several Claude Code plugins from one place**

Suppose a team has produced multiple Claude Code plugins, each one bundling a set of features for sharing. It now needs somewhere to host them as a collection and a way to distribute them. In Claude Code, a marketplace fills that role. To keep the two terms straight, choose a plugin when the goal is bundling features, and choose a marketplace when the goal is hosting and distributing a group of plugins.